**Q: A colleague told me plugin-dev's marketplace guidance has five "Marketplace Success" points: discoverable, professional, reliable, maintainable and user-focused. Did they get that right?**

They did. The best practices summary in `marketplace-considerations.md`, part of the command-development skill in the plugin-dev plugin (GitHub repository anthropics/claude-plugins-official), lists exactly those five under Marketplace Success, in this order: Discoverable, Professional, Reliable, Maintainable and User-focused. They describe qualities of Claude Code slash commands distributed through marketplaces. Marketplace Success sits between two other groups of five principles, Distribution Design and Quality Standards, which brings the summary to fifteen principles in total.